Concurrency is the default for tool calls that share a turn in the Claude API's Go SDK: the beta tool runner, `BetaToolRunner`, runs their handlers side by side. Any permission check that a handler makes inherits that condition. A developer writing such a check cannot count on one call finishing before the next begins and has to make it parallel-safe. In an approval-gated `send_email` tool, the check in question is the application-defined call `approved(input.To)`, made before the email is sent.